Someone who wants stale tool results or earlier thinking blocks removed server-side from a Claude conversation first needs to know which API provides this. The clearing is available for all models, in beta, and this stays true on every platform that supports it, from the Claude API to Microsoft Foundry. The feature is context editing, and the API that carries it is the Messages API, used with the beta header `context-management-2025-06-27`.